Whoever starts a sign-in isn't necessarily the person who approves it. The link can be handed to someone else, and if your back end takes the callback and relays the outcome to a waiting app, the starter is signed in as the approver even though `state` matches. For desktop, CLI and mobile apps, the Sign in with Claude beta therefore rules out polling. Have the app generate and store `state`, `nonce` and the code verifier, launch a browser at the authorization URL, accept the callback itself, and verify `state` and `iss` on that device.